**Two release archives, two sets of docs. Going back to the older self-hosted Claude Managed Agents build, I follow the older build's rollback instructions, right?**

No, it's the other archive. When your server uses workload authorization grants (the beta feature that gets an OAuth access token for each agent calling a protected MCP server), the full rollback steps are in the documentation inside the archive of the release that you're leaving. In a rollback of an upgrade, that is the release you upgraded to and are running now, not the one you're returning to. Keep that archive at hand, and save the API's record of each active `wag` credential before you begin.